An online furniture shop wants an agent to look up competitor prices, update a catalog file in its repository and open a pull request. Test runs keep stalling on a different missing piece each time, and the developer is tired of finding gaps one by one.

A Claude Managed Agents config can be checked beforehand by walking through the job clause by clause. It is viable only if:

- Every action maps to an enabled tool or MCP server. Looking prices up online needs `web_search` / `web_fetch` set to `enabled: true`, and opening a PR needs the GitHub MCP server.
- Every MCP server and repo mount has its credential.
- Every external host is reachable under the environment's networking choice.
- Every file, repo or dataset that the job references is mounted.
- "Done" is checkable.

Any gap should be resolved before the config is used.